Claude Fable 5.2 had one run at `low` effort and one at `high` in Anthropic's SWE-bench Pro measurements, both limited to 16,384 tokens per turn. The limit cut off 8 of the 463 `high` attempts, which count as failures, and none at `low`. A safety monitor in the evaluation environment stopped one further `high` attempt before it finished. It also counts as a failure even though its changes passed the tests; excluding it would put `high` at 96.5%.